**Q: Claude Desktop is set up to let cloud sessions use my Mac. How do I actually link a Claude Code cloud session to it, and how do I unlink it later?**

You connect by asking. Start a new cloud session and send a request that needs your computer, such as "Run the Xcode build on my Mac". Claude may ask whether you trust the session's repositories; if so, check the list and confirm. Next it asks to use a folder on your computer, and you select **Allow**. Before allowing, know that Claude can reach files outside that folder and that the session can no longer be shared.

To disconnect on claude.ai or in Desktop, select the computer's label at the top of the session, then select **Disconnect**.